**Refresh**, used on a linked cloud account in the Verification Portal, may not find a Claude Platform organization that was only just created. In that case the portal reports “No Claude Platform organization was found for this account”, and the organization isn't linked. Give it a few minutes and click **Refresh** once more. That remedy is tied to a condition: it applies when the organization was created recently. For further help, contact your Anthropic account team or Anthropic support.